**The connection check's two requests (Claude Tag gateway)**

The connection check is the console's test of a Claude Tag gateway when you connect it, and it sends two requests. The first carries an otherwise valid token whose subject isn't your organization; the gateway must answer 401 or 403. The second carries a token for the **Control subject**, a reserved test identity in your organization used only for this check; the gateway must answer 2xx. Any other status fails the check. A gateway listing exact subjects must include the control subject, while a prefix or `tenant` check accepts it automatically. Either way, map it to no service.